**Messages from other apps and bots in Claude Tag**

Claude Tag reads a message posted by another Slack app or bot as channel context, and it replies only when the message includes `@Claude`. Integration alerts and Slack workflow messages get the same treatment. A bot's top-level `@Claude` is answered in a thread under that message, with two exceptions: the channel's **Respond automatically** setting is off, or the channel is a Slack Connect channel, meaning one shared with another company. A person's mention reaches Claude in both of those cases.